Suppose you started dictating prompts in English on Claude for Android or iOS and now want to speak German, one of the languages supported in beta. The switch happens in Settings, which opens from the side menu when you tap the gear (or your initials or photo). Inside "Voice and dictation," the "Language" option under Dictation is where you pick the new one.